The "Analyze Photo with Claude" control from Claude for iOS, which sends images to Claude for analysis, can be placed on the Lock Screen on iOS 18 and above:

1. Touch and hold the Lock Screen until the customization screen appears.
2. Tap "Customize".
3. Select the lock screen to modify.
4. Remove one of the controls at the bottom with the Remove button (minus sign), then tap the Add button (plus sign).
5. Scroll or search for "Analyze Photo with Claude" and tap it.
6. Tap "Done".

It is then accessible without unlocking the device.